**Two colleagues, two answers about Bedrock and token counts. Who's right?**

*One says Bedrock can count tokens for any Claude model. The other insists it's only a handful. They're both pretty confident, and I'm lost.*

Each of them is describing a different platform, and each is correct about theirs. Token counting means measuring a message's tokens before sending it to Claude, and its Messages API support is split like this:

| Platform | Models with token counting |
| --- | --- |
| Amazon Bedrock | All models |
| Amazon Bedrock (bedrock-runtime) | Claude Opus 4.6, Claude Opus 4.5, Claude Sonnet 4.6, Claude Haiku 4.5 |

On bedrock-runtime, the count comes through Amazon Bedrock's `CountTokens` API. So find out which of the two your project uses. Claude Sonnet 5, for example, can be counted on Amazon Bedrock but is outside the bedrock-runtime list.